**Where do I manage federation rules in the Claude API, and what can I actually do with them?**

The Claude API's beta organization endpoints for federation rules all sit under the path `/v1/organizations/federation_rules`. Five operations act on the rules themselves: you can create a rule, list the rules, get a single rule, update one, and archive one. Three more operations handle a rule's workspaces: adding a workspace to a rule, listing a rule's workspaces, and removing a workspace from a rule. That makes eight endpoints in total, all sharing the same base path. Each of them requires an OAuth access token carrying the `org:admin` scope, and Admin API keys are not accepted.